# Five wrong assumptions about Claude Platform changes from October 2026

**"The 128 MB request limit was raised for every API on every platform."**
The change of October 28, 2026 was narrower. It raised the maximum request size from 32 MB to 128 MB for the Messages API and the Token Counting API, on the first-party Claude API.

**"Google runs Claude Models on Google Cloud (Anthropic managed)."**
Anthropic operates it. The offering, launched on October 22, 2026, is the Claude API reached through the customer's Google Cloud project. Google Cloud supplies access control through IAM and billing through Google Cloud Marketplace. Claude Opus 5.5 had fast mode there from the first day.

**"Any developer can create a key for the Claude Tag API."**
The Claude Tag API, which manages Claude Tag settings on Slack channels and workspaces, required an Admin API key created in claude.ai by the organization's primary owner. That key carries the `read:claude_tag` or `write:claude_tag` scope. The API was released in beta on October 23, 2026, and only Claude Enterprise organizations could call it.

**"Finding banned customers means opening every user profile."**
User profiles tell Anthropic which end customer a request is for. On October 21, 2026, they received the `enforcement_status` and `enforcement_actions` fields, which show whether Anthropic has restricted or banned that customer. The same release added an `enforcement_status[]` filter, so listing profiles with it finds those with an open restriction or ban.

**"Inference hooks are still a beta feature."**
For Claude Enterprise organizations, that stopped being true on October 20, 2026, when inference hooks came out of beta.